**Will adding the SMTP password wipe the other keys in `cma-server-keys`? I run self-hosted Claude Managed Agents on Kubernetes and I'm nervous.**

A merge patch keeps the Secret's other keys. Run this line alone, type the password, and press Enter, so the password stays out of your shell history:

```bash
IFS= read -rs SMTP_PASSWORD
```

Next, send the base64-encoded value as `CMA_MAIL__PASSWORD` and clear the variable:

```bash
[ -n "$SMTP_PASSWORD" ] && printf '{"data":{"CMA_MAIL__PASSWORD":"%s"}}' "$(printf %s "$SMTP_PASSWORD" | base64 | tr -d '\n')" \
 | kubectl -n cma-server patch secret cma-server-keys --type merge --patch-file /dev/stdin
unset SMTP_PASSWORD
```

Success prints `patched`. Check the names first: when `server.secretName` is set, patch that Secret instead, and when your values file has `earlierNames: true`, use the earlier object and command names.